Months ago, the IT lead at an engineering consultancy limited which Claude models and effort levels the staff could use. Now he is thinking about letting Claude choose models automatically, and he assumes that his limits will stay in force.

That assumption is wrong for three models. The feature is Auto, the model router announced in beta on December 14, 2026 for eligible Claude Enterprise organizations. Turning on Auto overrides any model and effort limits on Haiku 5.5, Sonnet 5.5, and Opus 5.5 in the unified Claude experience.

Turning it on also makes Auto the default, either for the whole organization or for chosen custom roles. If he is not ready to make it the default for everyone, he can choose specific custom roles when he turns it on in Organization settings > Models.